`correct = actual_intent.strip() == intent.strip()` is the scoring line in the Python evaluation function of Anthropic's Claude ticket routing guide. It trims surrounding whitespace from both strings and tests them for exact equality. Here `intent` is the label parsed from Claude's reply, and `actual_intent` is the expected label passed in from the test cases. That parameter is `actualIntent` in TypeScript, C#, Go and Java, and `$actualIntent` in PHP.